**Approval, Denial and Pend Letter Templates Compared**

The Prior Authorization Review skill, a Claude Code skill in the anthropics/healthcare repository, accepts custom templates for three kinds of notification letter. The three differ in two ways: the keyword that the file name must contain for the skill to match it, and the placeholders reserved for that letter type. Placeholders are bracketed names that the skill replaces automatically.

| Letter type | File name keywords | Placeholders for this type only |
|---|---|---|
| Approval | "approval" or "approve" | `[AUTH_NUMBER]`, `[VALID_FROM]`, `[VALID_THROUGH]` |
| Denial | "denial" or "deny" | `[DENIAL_REASONS]` |
| Pend | "pend" or "pending" | `[DOC_REQUESTS]`, `[RESPONSE_DEADLINE]` |

Approval templates have the most placeholders of their own. `[AUTH_NUMBER]` receives the generated authorization number, for example PA-20251207-47392. `[VALID_FROM]` gives the date on which the authorization starts and `[VALID_THROUGH]` the date on which it ends, each written as MM/DD/YYYY.

Denial templates have a single dedicated placeholder. `[DENIAL_REASONS]` is replaced with a formatted list of the specific reasons for denial, with explanations.

Pend templates have two. `[DOC_REQUESTS]` becomes a formatted list of the required documentation, and `[RESPONSE_DEADLINE]` becomes the date, again in MM/DD/YYYY format, by which the information must be submitted.